Setting up Claude Enterprise once was easy enough for Darnell, an admin at a construction management firm. His question now is what routine to follow so the settings do not drift out of step with how people use the product.

Anthropic's webinar "Controlling Cost and Maximizing Value: Guidance for Enterprise Admins" teaches a simple operating loop to run each quarter, in four steps: set defaults, monitor, share results back, adjust. The webinar covers tools that fit these steps, such as model defaults and spend limits, the analytics dashboard and Analytics Chat, and the spend report CSV export. Anthropic places the loop under proving value, next to the Claude Code Value tab (beta). Darnell can put the four steps on his calendar once every quarter.